**Q: My team went through the self-assessment in Anthropic's retail AI guide and we came out at 36 points. I think that puts us in the top tier. Am I reading it right, and what are we supposed to do next?**

Yes, 36 is in the top tier. The readiness matrix in Anthropic's Enterprise AI Transformation Guide for Retail rates eight dimensions from 1 to 6 each, and its scoring guide treats a total of 32-48 points as High Readiness. For retailers in that band, the guide recommends launching comprehensive transformation, with pilots running in parallel across three areas: customer experience, merchandising and operations.